**Q: How does the privacy-legal PIA skill handle California and other US state privacy laws? Anything it singles out?**

It treats them as regimes that regulate disclosures. For CCPA/CPRA and other US state privacy laws, the pia-generation skill in Anthropic's claude-for-legal repository tells Claude to check whether any data flow looks like a "sale," "share" or other regulated disclosure under the currently operative statutory definitions.

The skill singles out third-party advertising, calling it a recurring trap. It does not give a fixed answer on that point. Claude is told to research whether third-party advertising falls within the regulated category for the applicable regime, as part of the intake for a Privacy Impact Assessment (PIA).